Customers of a laundromat chain get a message when their dryer finishes. The developer moved that feature to a second version of the messaging service, and he wants Claude to use the new address while still recognising the retired one in older code. His first draft listed both addresses side by side.

An Agent Skill (instructions in `SKILL.md` that Claude loads when relevant) handles this with an "old patterns" layout. The live endpoint stands alone under the first heading. The retired one goes inside a `<details>` block whose summary line carries the version and deprecation date:

```markdown
## Current method

Use the v2 API endpoint: `api.example.com/v2/messages`

## Old patterns

<details>
<summary>Legacy v1 API (deprecated 2025-08)</summary>

The v1 API used: `api.example.com/v1/messages`

This endpoint is no longer supported.
</details>
```

He swaps in his own addresses and date. The v1 endpoint stays on record with a clear note that it is unsupported, and the main content names only v2.